`/ship`, Claude Code's command for opening a pull request, needs a branch that it can commit to and push. In detached HEAD state, check out a branch. In the middle of a rebase, finish the rebase. If the message is `A merge, rebase or similar is unfinished here`, finish or abort the git operation, and keep in mind that aborting can discard work. Then run `/ship` again with the same arguments.